# Troubleshooting: dictation in Claude for M365

Dictation lets you speak prompts in the Claude for M365 add-in for Excel, PowerPoint, Word, and Outlook. These entries cover problems with getting it to listen.

## I can't use Claude's dictation in Office on the web

**Cause:** Browser-hosted add-ins cannot reach the microphone, so the feature does not exist in Office on the web. It requires the desktop version of Excel, PowerPoint, Word, or Outlook.

**Fix:** Switch to the desktop application. If you stay in the browser, use the dictation built into your operating system, or the one your Office application provides.

## I can't tell whether dictation has started

**Check:** Dictation begins when you click the microphone icon at the right side of the chat input. Two signals confirm it: the placeholder text reads "Listening..." and the microphone button is highlighted.

## I want a different microphone

**Fix:** Rest the pointer over the microphone icon in the chat input until an arrow appears, then click that arrow to pick another microphone. The arrow shows up on hover, so look for it there.

## I'm on desktop and dictation is still unavailable

**Check:** The desktop application is one of two requirements. Your organization must also use direct Claude authentication. Dictation is unsupported when Claude for M365 connects through a third-party platform such as Amazon Bedrock, Google Cloud Vertex AI, Microsoft Foundry, or an LLM gateway, and in that case operating system dictation or Office dictation is the alternative.